Listing the Microsoft Teams teams a member belongs to takes `Team.ReadBasic.All`, and listing the channels inside those teams takes `Channel.ReadBasic.All`. Looking someone up by name or email address takes `People.Read`, which also shows contact details when the member runs Claude Desktop 19.9903.0 or later. None of the three is pre-selected, so an administrator picks them under **Access** and approves them in Microsoft Entra for the Microsoft 365 connector in Claude for Government's Claude Desktop.